**Q: Domino's India plugin for Claude: I can look at the menu without logging in, but ordering needs a login, right?**

Right. The marketplace listing for the Domino's India plugin says that menu browsing and store lookup may work without sign-in. Note the word "may": the listing presents this as possible, not guaranteed. Everything else that involves a transaction or your personal data is stricter, because "All transactional and personal-data tools require an OTP-authenticated session." An OTP is a one-time password used to verify you. In practice, you may be able to explore the menu and find a store first, but you need to complete OTP sign-in before placing an order or pulling up personal details. The plugin works in India only.